**Q: Where's the text on a C# Claude tool runner stream event? I expected to read it straight off `streamEvent`.**

It sits two levels down, and you reach it with a pair of `TryPick` checks. In the C# SDK's beta tool runner, which runs your tools and streams through `runner.Streaming()`, first test whether the event is a content block delta, meaning an incremental piece of content. Then test whether that delta is text. When both succeed, read `textDelta.Text`.

```csharp
await foreach (var stream in runner.Streaming())
{
    await foreach (var streamEvent in stream)
    {
        if (
            streamEvent.TryPickContentBlockDelta(out var deltaEvent)
            && deltaEvent.Delta.TryPickText(out var textDelta)
        )
        {
            Console.Write(textDelta.Text);
        }
    }
    Console.WriteLine();
}
```

`TryPickText` is called on `deltaEvent.Delta`. The `Console.WriteLine()` in the outer loop ends the line after each API call's stream.